Higher rate limits are something you can request on Claude Models on Google Cloud (Anthropic managed), the Claude API that Anthropic runs and that you reach through a Google Cloud project. To make the request, start from the rate limits information for this offering. Rate limits count as part of Claude itself, alongside models and API errors, so Anthropic Support (https://support.claude.com/en/articles/9015913-how-to-get-support) handles rate limit matters. Google Cloud Support covers a different set of topics: the account, access, and billing.